Priya leads a small integrations team and has been asked to connect three different projects to Zoom: a nightly reporting job, a customer-facing web app and a lobby kiosk. She assumes one login method will serve all three and wants to check before anyone writes code.

It will not. The OAuth flows guide in the Zoom plugin says Zoom supports four OAuth 2.0 flows: Server-to-Server (S2S) OAuth, User OAuth, Device Flow and Chatbot. The Zoom plugin is a partner-built Claude plugin in the GitHub repository anthropics/knowledge-work-plugins, made for planning, building and debugging Zoom integrations. Its guide exists to help choose among the four flows. For Priya, the reporting job on her own account points to S2S OAuth, the app for other Zoom users to User OAuth, and the browserless kiosk to Device Flow. Chatbot applies only to Team Chat bots.